A developer building a recipe assistant finds that replies to simple substitution questions consume more tokens than she expected, and she has been trimming prompts by hand to compensate. The Claude API has a setting aimed at this: effort, which sets how many tokens Claude spends on a response.

She passes it on each Messages API request, for example as `output_config={"effort": "low"}` in the Python SDK. The setting comes with a caution. Each Claude model is calibrated differently for the effort levels, so a level name does not mean the same token spend everywhere. If she settles on a level for `claude-opus-5-6` and later moves the assistant to `claude-sonnet-5-5`, she should measure the levels again on the second model before reusing her choice.